A staffing agency interviews candidates through Zoom calls embedded in its applicant site, and many candidates want to swap their messy kitchen for a plain backdrop. The agency's developer has been asked to write the requirements line on the "before your interview" page and to confirm the site is set up for it.

For virtual backgrounds in the Zoom Meeting SDK for Web, the browser-support reference in the Zoom plugin for Claude recommends requiring Chrome, Edge or Firefox, on desktop only, and making sure SharedArrayBuffer is enabled. SharedArrayBuffer is a browser feature that, according to the reference, needs the COOP/COEP headers turned on. Safari users won't have virtual backgrounds, and the reference lists iOS and Android browsers as lacking them too. The developer can confirm availability in the page with `typeof SharedArrayBuffer === 'function'`.